**Can I treat Amazon Bedrock's `400` as a "profile not found" check? My plan is that no error means the Claude user profile ID is good.**

The plan rests on a mistaken reading of that error. On requests that can carry a user profile ID (the identifier that attributes a Claude request to an end customer, sent in the request body on Bedrock), Amazon Bedrock returns a `400` when the ID is malformed. It makes no matching promise in the other direction: a Bedrock request that succeeds doesn't confirm that the ID corresponds to any of your user profiles. Use the `400` as a prompt to inspect how you build the value. For correctness, rely on your own records, sending only IDs of profiles you created and only from AWS accounts you linked.